Thinking block clearing is the Claude Platform feature to reach for when a multi-turn Claude Haiku 5.5 conversation carries old thinking that should be dropped. Claude Haiku 5.5 holds on to the thinking blocks of all earlier assistant turns, and those blocks count as input tokens. Claude Haiku 4.5 behaved differently, keeping the blocks of the latest turn only. Clearing takes the older blocks out.